Artifacts, in Claude Science, are the files that Claude produces from your analysis and sends to you in the chat. They include figures, tables and other files. When an artifact arrives in one format and you need it in a different one, you ask Claude for that format in the conversation.